`cma-dispatcher`, from the anthropics/anthropic-cli repository, gives each session of a CMA environment its own Kubernetes sandbox pod, and it names the session's handle after the session id. It lowercases the id, replaces each run of non-alphanumeric characters with `-`, and cuts the result so that twelve hex digits of `sha256(session id)` still fit a 63-character label. The object that receives this name depends on `-claim-mode`: on the claim path (`sandbox_claim`) it is the SandboxClaim, and on the direct path (`direct`) it is the Sandbox itself.